**Reading the last assistant text of a turn from a hook**

When a Claude Code hook, a handler triggered by a lifecycle event, wants the final text the assistant wrote in a turn, the field to use is `last_assistant_message`, which comes with the `Stop` and `SubagentStop` events. Opening the conversation file is less reliable for this purpose, because the newest messages of the turn in progress might still be missing from it at the time the hook runs. The location of that conversation JSON is supplied in the hook's input as `transcript_path`.

```json
{
  "session_id": "abc123",
  "transcript_path": "/home/user/.claude/projects/.../transcript.jsonl"
}
```